A technology reporter is writing about whether AI companies are directing their most capable models toward protecting software. He needs one concrete example and an explanation of why the company considered the matter pressing.

Project Glasswing is such an example. Anthropic announced it as "our urgent attempt to put the strong cybersecurity capabilities of our newest frontier model, Claude Mythos Preview, to use for defensive purposes." Claude Mythos Preview was Anthropic's newest frontier model at the time of that announcement.

For the explanation, the reporter can cite two documents: the Project Glasswing announcement and the technical blog post that accompanied it. In both, Anthropic described how AI models are rapidly reducing the resources, time and skill needed to find vulnerabilities in software and exploit them.